A designer wants a screenshot of one component in one specific state, without clicking through the whole app to get there. A colleague writing browser automation wants the same direct access for a script.

The Verifiable React sample in Anthropic's anthropics/cwc-workshops repository gives every pairing of unit and fixture its own deep-linkable route. A unit is a registered component or feature, and a fixture is a named, reproducible render configuration. The route has this shape:

```
/verify/:unit/:fixture
```

Visiting it mounts only that unit, in a known state, with no app shell. An agent or Playwright can navigate there, observe the page and read the result. For the designer's picture, appending `?chrome=0` to the route gives a clean screenshot.